An IT administrator at a logistics firm has been asked which rooms in the company's Slack are already hooked up to Claude. Anthropic's beta Organization API answers this with List Slack Channels:

```
GET /v1/organizations/claude_tag/slack_channels
```

The call covers one Slack workspace and returns the channels in it that are set up for Claude Tag, newest first by `created_at`. It is not a directory of every channel. A channel that has not been set up does not appear, since the full list of a workspace's channels lives in Slack itself. One case can surprise her: if the organization owns the workspace only through a Slack Enterprise Grid, the request returns 404 until that workspace is set up.